A team runs an agent that labels incoming bug reports over a long conversation. Partway through, it needs to think harder and gain one extra tool, and the team flips both switches whenever the need arises. On the Claude API, both changes break the prompt cache, so their timing affects the bill.

The cheaper moment is the first request after compaction, the step that replaces a long history with a summary. Anthropic tested this with a long triage agent on Claude Sonnet 5 and the 5-minute cache. Sessions started at low effort, then switched to the default effort and added one tool. Making those changes mid-session cost $0.20 USD more per session than making them together right after the first compaction, with a 95% confidence interval of $0.11 to $0.29 USD. The team can queue both changes and apply them on that request.